Reviewing pull requests eats most of Kwame's afternoons, and his comments repeat: tests were skipped, a route was named inconsistently, a password landed in a config file. He would like the team's coding assistant to be told the house rules up front.

In Anthropic's guide "Scaling agentic coding across your organization", the sample project-level CLAUDE.md puts such rules under Claude Code Guidelines:

```markdown
## Claude Code Guidelines
- Always run tests before committing: `npm test`
- Use TypeScript for all new modules
- Follow our API naming convention: `/api/v2/tasks/{resource}`
- Security: Never commit API keys or database credentials in code
```

The four bullets illustrate project rules for Claude Code: run the tests before a commit, write new modules in a specified language, follow the project's API naming convention, and keep API keys and database credentials out of committed code. Kwame can keep that shape and insert his own test command, language and route pattern.